**Q: Doesn't Saypage's comment skill for Claude just fire off a reply to every comment it finds, even ones I've already handled?**

It doesn't. The `comment-replies` skill in the Saypage plugin, as described in the Claude marketplace listing, fetches the comments and skips the ones that have already been answered. It then sorts the remaining comments into categories, which include keyword requests, buyers, questions, conversation, criticism and praise. A comment from a buyer therefore lands in a different group from a critical one. The skill's stated scope is answering comments on the user's own Instagram posts, and it does this work with Saypage.